The owner of a quilting-pattern shop has two Claude keys in her password manager, one tied to the "storefront" workspace and one service account key covering the whole organization. She wants to know where each would land if handed to Terraform.

The Anthropic Terraform provider treats them differently. A workspace-scoped Developer API key acts in the workspace that it's scoped to, here "storefront". A personal or service account key scoped to the organization counts as an organization-level credential until the provider block sets `workspace_id`:

```hcl
provider "anthropic" {
  organization_id = "00000000-0000-0000-0000-000000000000"
  workspace_id    = "wrkspc_00000000000000000000000"
}
```

With that line, the organization-scoped key acts in the named workspace and can also manage the organization resources that accept such a key. The provider stops with an error if the key can't use that workspace.